Crisis support resources in Claude are links to help that Claude may sometimes show, either in a banner or inside its responses. They come in two kinds. The first is crisis helplines, where a person talks with someone trained to help, by phone, text, or chat, at any time of day. The second is a digital safety plan, which is a short, personal plan that someone makes to help get through moments when thoughts of suicide or self-harm come up.